A developer paying for a research or knowledge-work pipeline on the Claude API can often cut spend while losing little accuracy. In runs that Anthropic published, cost per task on such work dropped by between a third and a half at the `low` level, with scores only a few points down. No measurable gain came from choosing `high` over `medium`, which reached the same accuracy more cheaply, and lower levels finished more quickly. The control behind this is effort, set through `output_config.effort` on Claude models that support it. Exact numbers vary by model, so confirm them on the workload.